Before her team lets Claude Code install packages and run scripts, Amara, a network engineer, wants to know what stops a script from simply opening its own connection to any server it likes.

With Claude Code's Bash sandboxing, the operating system does. By default it blocks a sandboxed command's direct network connections, so the command connects through a sandbox network proxy that runs on the same computer. The proxy checks each host, meaning a website or server named by its domain such as `example.com`, against the allowed and denied domains. The allowed list starts empty.

Amara should note one limit in her review. The proxy checks hostnames, and that can leave room for domain fronting, so an approved hostname is not an airtight guarantee about where the traffic goes.